**Q: Does Anthropic's claude-for-legal repo have anything for memorizing rules, or is it all outlining and case briefs?**

It does. The law-student plugin in the GitHub repository anthropics/claude-for-legal includes a flashcards skill, invoked as `/law-student:flashcards`. It can generate new cards or drill existing ones, and its target is black-letter memorization, meaning recall of the rules themselves.

Three design choices define it. Cards are sorted into Leitner-style buckets, groups that a card moves between according to how well the student recalls it. Decks are stored as markdown, organized per subject. The drill mode relies on self-assessment: the student answers, sees the card's answer, and rates their own attempt.